**Q: If I bump the workspace VM disk size in Claude Desktop, do people lose their files? And how do I back out later?**

Nobody loses files. After you raise `workspaceVmDiskSizeGB`, the key that sizes each user's disk for Claude's working files on third-party deployments, an existing disk keeps its contents. It expands the next time the VM starts while the device has at least 5 GB free.

To stop enlarging disks later, set the key to 10. Deleting the key from your configuration has a side effect: it switches off space reclaiming as well. Setting a lower number also leaves disks that have already grown at their current size, since lowering the value never shrinks a disk.